New lines of OTLP (OpenTelemetry protocol) JSON are the sign that folder storage for Claude Desktop on third-party (3P) logs is working. Two things happen first: the OpenTelemetry Collector is restarted after the `file/claude` file exporter has been added to its configuration, and a user runs a task or a Code session in the app. The place to look for those lines is `logs.jsonl` in the folder `/var/log/claude-otlp`.